A developer runs a long-form tabletop game master on the Claude API. Campaigns last hundreds of turns, so the app replaces old turns with a summary it writes itself and keeps the last few exchanges word for word. On a model with preserved thinking, where each `thinking` block's signature records the conversation before it, that rewrite counts as a history edit, and the reasoning in the kept turns stops verifying.

On-demand compaction (beta `compact-2026-09-04`) is the append-only way to summarize in the background or to summarize while keeping a recent tail. The server writes the summary as a signed block, and thinking in the kept turns stays valid. The app asks for it with one request field:

```json
"compaction": {"type": "summarize"}
```

Supported models differ by platform, so the developer checks that the game's model is listed for the platform in use.